Priya leads a small mobile team that has been asked to let customers join video meetings from inside the company's Android app. Before anyone writes code, she wants to know how to divide the work into parts with clear responsibilities.

The Android architecture guide for the Zoom Meeting SDK gives her a starting structure. The guide belongs to the partner-built Zoom plugin, a Claude plugin for planning, building and debugging Zoom integrations, in Anthropic's knowledge-work-plugins GitHub repository. It describes a model with four layers: an app UI layer, a meeting orchestration layer, an SDK facade layer and a backend signing service.

The guide's reasons for the split are that the SDK secret stays server-side, the UI does not own auth or security logic, and join or start failures get a deterministic retry policy. Priya can sort her team's tasks under those four layers.